**Closing the incident ticket too early**

A used-car marketplace killed a suspect sandbox of its pricing agent on self-hosted Claude Managed Agents and force-stopped the work item. The team lead is ready to mark the incident resolved.

One step remains: revoke and replace each credential that the sandbox could read. An example is the environment key of a worker that polls for work. The server API key deserves particular attention, because code that has it can unpause agents.

Replacing credentials doesn't necessarily close existing connections. Event streams that a leaked key or worker token opened can stay open until the servers are restarted. Before restarting, the team checks whether each server has a database, since a restart erases a server that has none. On such a server, the lead must weigh closing those streams against losing what the server holds.